**Q: My web app only has to get people into a Zoom call, and it's fine if that happens in Zoom itself. A plain meeting link is enough, right?**

Yes. The meeting-links guide in the Zoom plugin for Claude, a partner-built plugin in Anthropic's knowledge-work-plugins repository, says to use the `join_url`, Zoom's meeting link, in the situation you describe. It names two conditions: you are sending a user to the Zoom client or the Zoom web client, and you do not need embedded UI inside your application. Your app meets both, since the call takes place in Zoom and nothing has to appear within your own interface. If the meeting later has to be embedded in your app, the same guide points to the Zoom Meeting SDK instead.